Before relying on a table of reference values, a reviewer at a small biotech wants to know which checks it backs up and which it leaves without a benchmark.

For the reference panel on the Binder Gauntlet back-tests page (binder-gauntlet/backtests.md), the coverage is stated against Part B, the "developability profile" of the `binder-gauntlet` skill. Covered are B1, liabilities with exposure and interface membership; B2, charge; B3, hydrophobic surface by face; the heuristic half of B4; and the A280 and host notes of B8. A280 is absorbance at 280 nm, the routine way to measure protein concentration.

Items B5–B7 and B9 are not covered, because they need tools the page does not assume. The reviewer will find no reference ranges for those items there.